**Can the MCP Inspector actually display a tool's UI? And is there somewhere to follow slow tool calls? I only ever set `capabilities.tasks` for that.**

Yes to both. When a server exposes MCP App tools, the MCP Inspector web client adds an **Apps** tab that renders a tool's UI inside a sandboxed frame.

Long-running tool calls are tracked in the **Tasks** tab. What triggers it depends on the protocol era: `capabilities.tasks` is the condition in the legacy era, while in the modern era the tab appears when the server has the tasks extension. So `capabilities.tasks` covers the legacy case, and for a modern-era connection your server needs the tasks extension.